Whether self-hosted Claude Managed Agents was deployed on Kubernetes or started with the quickstart stack, a client connects through two environment variables, one for the address and one for the key. On Kubernetes, leave the port-forward running after you set them. With the quickstart stack, the address is port 8400 on the local machine. The variables are `ANTHROPIC_BASE_URL` and `ANTHROPIC_API_KEY`, and for the quickstart stack the first is set as `ANTHROPIC_BASE_URL=http://127.0.0.1:8400`.